**How can Anthropic locate my specific failed call?** *Got a 500 from a Claude Managed Agents endpoint. I was going to report it with just the session name and the time.*

Add the `request_id`. A Managed Agents (beta) error body carries it as a top-level field, and it lets Anthropic trace that request end-to-end. Status 500, error type `api_error`, signals an internal server error, and its body follows the standard shape:

```json
{
  "type": "error",
  "error": {
    "type": "api_error",
    "message": "Description of what went wrong"
  },
  "request_id": "req_011CRv1W3XQ8XpFikNYG7RnE"
}
```

Copy the value exactly into your report. The advice is not limited to 500s: include the `request_id` whenever you report a Managed Agents issue to Anthropic.